Crossword constructors use a clue-drafting tool built on the Claude API with Claude Opus 5.6. To shrink payloads, its developer drops the reasoning from the third of five assistant turns before resending the conversation. No visible text was edited, yet the request is rejected.

The cause is the prefix check. Claude Opus 5.6 has preserved thinking, and every request that sends thinking blocks back to such a model is checked. The check fails when `system`, `tools`, or an earlier message changed after Claude produced a block. It also fails when a thinking block that sits between others was left out or moved, which happened here. On Claude Opus 5.6 the result is a 400 error unless the request chooses a behavior with `prefix_mismatch_behavior`; unset Message Batches items get no error.

The fix is to resend each assistant turn exactly as the API returned it.